A marketing agency's content agent relies on a skill that lives in someone else's GitHub repository. The developer has been copying the folder into the agency's project and forgetting to refresh it.

With `ant apply`, the CLI command (version 1.30.0 or later) that creates and updates Claude API resources from files, a skill reference can be a GitHub URL in this form:

```text
https://github.com/<owner>/<repo>/tree/<branch>/<dir>
```

A directory of Anthropic's open-source skills repository, `https://github.com/anthropics/skills`, is one valid target. The command downloads the directory and uploads it as the skill.

The reference is pinned to the commit it resolved to, so later pushes to that branch don't change the agent. To move to a newer commit, the developer runs:

```bash
ant apply --upgrade
```

If the repository is private, `GITHUB_TOKEN` has to be set.